**Our offboarding job strips every Bundle from every Slack channel. Will it clear the on-call setup's Bundle too?**

*The job loops over attachments with the Claude Tag API. I assume an admin key can remove any of them.*

It won't clear that one. The Claude Tag API, which is in beta and available to Claude Enterprise organizations only, can't attach or detach the Bundle that belongs to an on-call setup. A Bundle is a named set of access, such as connectors, repositories and credentials, that Claude uses in Slack.

A second restriction applies to places rather than Bundles. Where the on-call setup manages a channel or workspace, the API can't change Bundle attachments there. Have your job skip the on-call setup's Bundle and also skip any channel or workspace that the setup manages.